**The Stats panel and cache tokens**

The Stats panel in Claude Code was improved in version 2.1.221, released August 4, 2026, to count cache tokens in its token totals. It also gained a breakdown of those totals into four categories: input, output, cache read and cache write. The last two categories are where cache tokens appear.